**Building an app and controlling who can use it**

Turning existing data into an app involves both layout and access. On the layout side, Claude can generate the app over the user's data and add and arrange its pages and blocks. On the access side, it can handle sign-up and login configuration, user groups, page permissions and app user management. Claude gains these abilities in the app builder Softr through the Softr connector.